**Leftover model names from another provider**

An organization that points its Enterprise Admin Console connection at one provider may still have model names written for another provider in its computers' managed settings. Those names carry over when Claude Code in the terminal uses the console, so an administrator has to delete the mismatched ones from the managed settings. The three Claude Code settings to review are `model`, `fallbackModel`, and `modelOverrides`.